**Writing the `model` value for a current Opus release (Python, Google managed)**

No date suffix is needed when a request to Claude Models on Google Cloud (Google managed) targets Claude Opus 4.6 or a later Opus model. The version number alone, with hyphens in place of dots, completes the Agent Platform ID. Opus 4.6, 4.7 and 4.8 become `claude-opus-4-6`, `claude-opus-4-7` and `claude-opus-4-8`. Opus 5, 5.5 and 5.6 become `claude-opus-5`, `claude-opus-5-5` and `claude-opus-5-6`. This Python call selects Claude Opus 4.8:

```python
from anthropic import AnthropicVertex

client = AnthropicVertex(project_id="MY_PROJECT_ID", region="global")

message = client.messages.create(
    model="claude-opus-4-8",
    max_tokens=1024,
    messages=[{"role": "user", "content": "Hey Claude!"}],
)
```